**Display names for rate limit groups and RBAC roles in C#**

Both rate limit groups and RBAC (role-based access control) roles gained a `display_name` in the Anthropic C# SDK, and each addition came with a deprecation. For roles, release 12.54.0 on 2026-10-07 put `display_name` on the role and marked `name` as deprecated. For rate limits, release 12.49.0 on 2026-09-18 introduced `group`, which carries the `display_name`, and marked `group_type` as deprecated.